**Cloverleaf's claim about the basis of its guidance in Claude**

Cloverleaf states that the guidance given through its Claude integration is "grounded in validated assessment data, not stereotypes." The statement appears among the key features on its Claude marketplace listing and is Cloverleaf's own claim. The assessments behind the guidance are personality and strengths assessments a team has already taken, including DISC, 16 Types, Enneagram and Motivating Values.